An engineering director is skeptical of an automated code reviewer and asks how anyone could know whether it catches the bugs that matter. The authors of Anthropic's "The path to an AI-native SDLC" (December 17, 2026) describe how Anthropic handled this for its own reviewer. They built the reviewer's eval set, a collection of test cases that define correct results, from past pull requests (PRs) that caused incidents, together with the reverts and fix-forwards that followed those PRs. Engineers who knew the code confirmed each bug. The director can follow the same pattern: collect the PRs behind past incidents, gather the reverts and fix-forwards attached to them, and ask engineers familiar with that code to confirm each bug before it becomes a test case.